**Upgrading a release on a cluster that already reached 1.36.3-gke.1767000**

A cluster at GKE 1.36.3-gke.1767000 or beyond changes how a release upgrade of self-hosted Claude Managed Agents runs, if its sandboxes still need migrating from Agent Sandbox `v1alpha1` to `v1beta1`. Skip the `helm upgrade` that the upgrade guide gives for the sandbox chart. Bring the server chart up to the new release, then take the migration path that matches the GKE version: the immediate move, with upgrades held, while both APIs are served, or cluster recovery at 1.37.2-gke.1325000 and later.